# Troubleshooting: `settings.read: refused to the engine` in Claude Code

**Symptom.** You wrote a Claude Code mod, a module of hooks that Claude Code loads, and its `settings.read` hook returns a value for a settings key. The value doesn't take effect, and the debug log from `claude --debug` contains `settings.read: refused to the engine`.

**Meaning.** Claude Code asked for settings and the request was refused. It then discarded the value from every `settings.read` hook, including hooks that did nothing wrong, and the settings' own values stand.

**Diagnosis.** When a `settings.read` hook refused by returning `{ deny: reason }`, the line carries that hook's reason:

```text
settings.read: refused to the engine (engine: $.settings.read: <reason>); the settings' own values stand
```

Copy the reason from the parentheses and search your mod's code for it.

**If the search finds it.** Your hook refused the request. Change the hook so that it returns `{ value }` when `next.origin` shows that Claude Code is the one reading settings.

**If the search finds nothing.** Turn off your other mods one at a time, start a new session after each, and check that session's debug log for the line. When the line disappears, the mod you turned off last is the one that refused, and it should stay off. If your organization deployed one of the mods, ask your administrator to turn it off.

**If the line outlasts every other mod.** Set the keys your hook returns in a settings file. Values from a settings file still apply while this line appears in the log.